**Q: Can Claude inference be kept in the United States, and does that cost extra?**

Yes on both counts. For workloads that need to run in the US, Anthropic offers US-only inference for Claude, where inference means the model processing a request and producing its response. Claude's pricing page lists it at 1.1x pricing.

The 1.1x multiplier covers both input tokens and output tokens, so each costs 10% more than it would at regular pricing. As a matter of arithmetic, input and output token usage that would otherwise cost $100 comes to $110 with US-only inference.